An administrator at a Claude Enterprise organization may want to introduce allow-or-deny checks from an AI security server without rejecting anyone's prompts right away. Watching verdicts on real traffic while acting on none of them is shadow mode. Sending just part of the traffic for inspection is the rollout percentage. Exempting people by role is done with exclusions, which apply only to members who are on **Custom roles** and also hold a chosen role. All three are rollout controls of Inference hooks.